`hooks/hooks.json` in `enterprise-devops`, the made-up Claude Code plugin that serves as the advanced example of the plugin-structure skill (part of the plugin-dev plugin in Anthropic's claude-plugins-official repository), is a JSON object keyed by hook event name. Its four keys are `PreToolUse`, `PostToolUse`, `Stop` and `SessionStart`. The value under each key is an array of entries, and every entry has a `matcher` and a `hooks` array. One of the four events looks like this:

```json
"SessionStart": [
  {
    "matcher": ".*",
    "hooks": [
      {
        "type": "command",
        "command": "bash ${CLAUDE_PLUGIN_ROOT}/hooks/scripts/security/validate-permissions.sh",
        "timeout": 20
      }
    ]
  }
]
```